**xlsx-author**

`xlsx-author` is a skill in the Month End Closer plugin, listed in the Claude marketplace. It produces a `.xlsx` file on disk in headless fashion, instead of driving a live Excel workbook. The skill is meant for managed-agent sessions in which no Office app is open, so the workbook is delivered as a saved file.